# Test first: adding an untyped parameter to a Rust request

Suppose the Claude API accepts a parameter, called `new_parameter` here as a placeholder, that the Anthropic Rust SDK (beta) has no type for. You want to confirm that your code path still works after adding it. The SDK's mock client suits this, and it exists only when its Cargo feature is on:

```bash
cargo add anthropic --features test-util
cargo add serde_json
```

```rust
use anthropic::{
    transport::mock::MockHttpClient,
    types::messages::{Message, MessageCreateParams, MessageParam, Model},
};

#[tokio::main]
async fn main() -> anthropic::Result<()> {
    let api = MockHttpClient::new();
    api.push_message(Message::mock("Hi!"));

    let params = MessageCreateParams::builder()
        .model(Model::ClaudeOpus5_6)
        .max_tokens(1024)
        .messages([MessageParam::user("Hello, Claude")])
        .build();
    let params = params.extra_field("new_parameter", true);
    let message = api.client().messages().create(params).await?;

    assert_eq!(message.text(), "Hi!");
    assert_eq!(api.last_request().json()["max_tokens"], 1024);
    Ok(())
}
```

Step by step:

1. `push_message()` queues the canned reply, which `Message::mock("Hi!")` builds.
2. `extra_field()` attaches the parameter by name to params that are already built.
3. `api.client()` supplies the client, and the call returns the queued message, so `text()` is "Hi!".
4. The mock keeps a record of what reached it. `last_request().json()` exposes the most recent request as JSON, which lets the second assertion check the outgoing `max_tokens`.

The response side has a matching technique. A field without a Rust type is read from the message's JSON form:

```rust
let fields = serde_json::to_value(&message)?;
println!("{}", fields["new_field"]);
```

If the response has no `new_field`, this lookup gives null, so the code that consumes the value should handle that case.